**Comparing positions across several matters**

Suppose a lawyer wants to see how liability caps were handled in the last five vendor matters. In Anthropic's employment-legal plugin, found in the claude-for-legal repository, that requires reading files from several matter folders, and the matter-workspace skill sets two conditions for it. The user has to ask explicitly for the cross-matter view, because the default remains loading just the active matter. And a flag in the practice-level CLAUDE.md has to be `on`, namely `Cross-matter context:`.